**Q: What exactly does Claude Code check in a plugin's `plugin.json`, and when?**

Claude Code validates the manifest when the plugin loads, and the checks fall into three levels.

- **Syntax:** the file is valid JSON, has no syntax errors, and uses the correct field types.
- **Fields:** `name` is present and validly formatted, `version` follows semantic versioning if it is present, paths are relative with a `./` prefix, and any URLs that are present are valid.
- **Components:** referenced paths exist, hook and MCP configurations are valid, and there are no circular dependencies.

A well-formed path can thus pass the field check and still fail the component check if nothing exists at that location.